Effort level, thinking type and fast mode are three request settings that server-side fallback may not carry over to the model that finally answers. Server-side fallback, in beta on the Claude Messages API, retries a refused request on a fallback model. When that model lacks the requested effort level, thinking type or fast mode, it applies its own default. The API raises no error when this substitution happens, so the change is silent.